**What's `provenance` on Compliance API local session messages, and can I drop the rows where it isn't null?**

Keep them. `provenance` describes how a message's content was captured in a local session transcript, which covers a session on a user's machine in a Claude Enterprise organization. The usual value is `null`, meaning verified content captured by the Claude API. Anything else is an object whose `type` flags an exception:

- `content_unavailable`: the content cannot be returned.
- `client_asserted`: assistant history supplied by the client, with unverified authorship.
- `synthetic_marker`: a record the endpoint generated itself.

Treat these as records that are present but unavailable or unverified, not as missing ones. Your code should also tolerate `type` values and reasons it doesn't recognize.

```json
"provenance": {
  "type": "synthetic_marker"
}
```